The first instinct of a survey-analysis startup's founder, on seeing 403 `user_profile_not_billable`, is to send the affected consultancy a reconnect link. With linked billing (Claude Platform OAuth, beta), which charges Claude API requests to a customer's organization, relinking the same organization can fix only one cause, so diagnosis comes first, in this order:

1. **Credential:** the request must use the app's operator service account or a customer's access token.
2. **Operator-only authentication:** when it's off, only the customer's access token bills them. This is the cause that relinking can fix.
3. **The customer's organization:** it must pay Anthropic directly and have billing set up.

If the consultancy shows as **Linked** and the request is correct, the cause is something only Anthropic can see. Send a refused request's ID to Anthropic support, or to your Anthropic account team if you have one.